A developer who wants to watch delegated coding work and redirect it midway can follow progress in real time and steer Claude onto a different course while the tasks are still underway. Every session where this happens has an isolated environment of its own. Anthropic built these abilities into Claude Code on the web, its browser-based feature for delegating coding tasks, later renamed cloud sessions.